**Q: Halfway through a refactor, my agent listed the remaining steps and quit. It's Claude Fable 5.2 at `low`. Bug?**

This is a known behavior. Claude Fable 5.2 sometimes ends a turn before the work is done, and it happens more often at `low` and `medium` effort, the levels where it thinks less. For agentic work at those levels, include system prompt text telling it to finish the whole task. The suggested text begins like this:

```text
# Finishing work
Please avoid stopping while you still owe work the user asked for. Be persistent and do not stop unless needed.
```

The rest tells the model to work through ordinary obstacles and leave deliberate blockers alone. Add such text in new conversations only, because resuming a stored conversation after changing `system` can return a 400 error.